Three top posting slots per network, shown in the brand's time zone, are what a Claude user receives when looking for the best days and hours to post according to Metricool. An offer to schedule a post in the highest-ranked slot comes with them. The skill responsible is `metricool-best-time`, part of the Metricool Social Media Management plugin.